Narrowing which domains an agent may search or fetch does not have to depend on the environment in Claude Managed Agents (beta). This matters for self-hosted environments and for cloud environments set to `unrestricted`, since neither constrains `web_search` or `web_fetch`. The control sits in the agent toolset, where each tool has an entry. Adding `allowed_domains` or `blocked_domains` to that entry restricts the tool further.